A branch that detects streaming-helper objects may stop running after an upgrade to the `anthropic` Python SDK 1.x, with no deprecation warning to signal it. In 0.x a shim let `isinstance(x, anthropic.Stream)` or `AsyncStream` match what `client.messages.stream()` produces, and without it the test gives `False`. Raw `create(stream=True)` streams still call for `Stream`. Helper objects are identified by `anthropic.lib.streaming.MessageStream`, or `AsyncMessageStream` in async code.

```python
from anthropic.lib.streaming import AsyncMessageStream, MessageStream

is_helper_stream = isinstance(x, (MessageStream, AsyncMessageStream))
```